**Questions before scheduling morning-plant-pulse**

*What sets it off?* The `morning-plant-pulse` skill, which produces the overnight production report in the Claude for Manufacturing plugin, is used when someone schedules the daily production run. It also responds to "morning plant pulse," "run the morning pulse," "update the operations dashboard" and "do the overnight report."

*Why is there no approval step?* The skill explains that it reads data, produces a page and writes to no system of record. The dashboard that it publishes is kept in the user's own Claude artifact store, and that store is not a system of record. This is the stated reason it is safe to run unattended.

*Can the plugin's other chains be scheduled too?* According to the skill, no other chain in the build should ever be scheduled. The pulse is the only scheduled chain and the only one with no approval gate.

*Which connectors does it need?* It needs none and runs on the export folder alone. Planning, production and maintenance exports are read as CSV or XLSX files from the M365 export folder. A connected ERP, either NetSuite or Infor M3, supplies standard cost and open work orders. For maintenance work orders in progress, the skill uses a CMMS (maintenance system) connector if there is one and the maintenance export otherwise.

*What happens first in a run?* Before reading inputs, the skill tells Claude to find the plant setup with this command, run from the task's own folder and without ever changing directory into the plugin:

```
python3 -I <this skill's folder>/../../shared/scripts/plant_setup.py find
```

Claude then does the `setup_page_first` step and reads the profile at `profile_path`, along with any rate at `rates_path`.